Oren is building an internal dashboard where team leads adjust which GitHub repositories Claude can write to or only read. After a lead saves a change, he wants the page to show the two lists, and he needs to know what the reply looks like.

Update Bundle Repositories, in the beta Claude Tag API (`POST /v1/organizations/claude_tag/bundles/{bundle_id}/repositories`), returns a `BetaClaudeTagBundleRepositories` object. It describes the GitHub repositories a Bundle grants Claude write access or read-only access to. An example 200 response is:

```json
{
  "bundle_id": "capp_011CZkZjLP1cWxj5EtMmdgbq",
  "read_only_repositories": [
    "acme/docs"
  ],
  "repositories": [
    "acme/api",
    "acme-labs/*"
  ],
  "type": "bundle_repositories"
}
```

Oren fills the write-access column from `repositories` and the read-only column from `read_only_repositories`. He matches the reply to the right team with `bundle_id`, and `type` holds the value `bundle_repositories`.